**I coach math teachers, and I'm tired of tools that label kids as "low" or "struggling." How does Anthropic's `k12-check-for-understanding` skill talk about students?**

The `k12-check-for-understanding` skill requires asset-based language in both of its output files and in every chat message. It bans the words "weak," "fragile," "can't," "behind," "deficient," "low," "struggling" and "failing." The replacement it calls for is specificity, not euphemism, meaning a precise description of what the student is doing. Its own example rejects "fragile understanding of denominators" in favor of "treats the denominator as a count of parts rather than the size of each part."